Validating tool input becomes the application's job when Claude Fable 5.2 or Claude Mythos 5.2 runs in an organization that has customer-managed encryption keys. Requests there should omit `strict`, the setting that turns on strict tool use. Switching to JSON outputs doesn't get around the limit, because that feature is unavailable under the same condition. Strict tool use and JSON outputs both belong to structured outputs, which these two models don't offer to organizations with customer-managed keys.